**Q: Why am I seeing "user" messages in my Claude Agent SDK stream when I only sent one prompt? Nobody typed anything else.**

Those are most likely tool results. The Claude Agent SDK yields a `UserMessage` after every tool execution, and it holds the tool result content that is sent back to Claude for its next decision. For example, when Claude calls `Bash` to run `npm test`, you get an `AssistantMessage` with the tool call and then a `UserMessage` with the test output.

The same type has a second use: any user inputs that you stream in the middle of the loop are emitted as `UserMessage` too. So the type alone doesn't mean a person wrote the content. In TypeScript, the content blocks sit at `message.message.content`.